`check_bounding_boxes.py` is a validation script in the pdf skill of the anthropics/skills repository. It reads `fields.json`, the file of label and entry boxes for a non-fillable PDF form, and looks for two problems: bounding boxes that intersect, and entry boxes too small for the font size. FORMS.md tells Claude to run it before filling under both Approach A (structure-based coordinates) and Approach B (visual estimation), and to fix any errors it reports before the form is filled.

```
python scripts/check_bounding_boxes.py fields.json
```